The Optimization Function Selection skill in Anthropic's bio-research plugin advises a speaker to state the project's evaluation framework within the first 2 slides of a talk. It supplies one opening frame per project type. Basic science gets "The goal of this work is to understand [fundamental process X] in [general system Y]". Technology gets "We're developing a technology that will enable [critical experiment X] for [community Y]". Application gets "This invention addresses [problem X] affecting [N] people". The bracketed parts are placeholders that the speaker fills in.